**Same workload, two different status codes**

An analytics tool lets users upload any spreadsheet, then asks Claude Sonnet 5.6 for JSON that matches a schema built from that sheet's columns. The team runs one deployment on the Claude API and another on Amazon Bedrock. On busy afternoons the first logs 429s while the second logs 529s, and the team has filed them as separate bugs.

They can share one cause. On Claude Opus 5.6 and Claude Sonnet 5.6, an organization has a share of time for compiling JSON output schemas. When that share is used up, the Claude API returns a 429 with error code `schema_compilation_rate_limit_exceeded`. On Amazon Bedrock and Vertex AI the same condition is a 529.

The remedies are retrying later or sending fewer different schemas. On Bedrock and Vertex AI the error is more likely even with one schema, so those deployments should send more slowly.